**Effort levels are relative to the model**

An effort level in `output_config.effort` describes behavior only on the Claude model where it was measured. Models start from different default efforts, and the number of tokens allotted to a level can shift from one model to another. When a Claude API workload migrates, its effort sweep (the replay of sample requests at each level to compare pass rate and cost) is run again from the beginning. The new model's own default is the starting point, and the previously chosen level is not carried over.